**Q: Does `claude_meetings` capture everything Claude Meetings uses? I was going to report it as our total meetings usage.**

No, it would understate it. In the legacy Claude Enterprise endpoint `GET /v1/organizations/analytics/user_usage_report`, the product value `claude_meetings` means work that Claude Meetings runs for the organization rather than for a user account. Some of that organization-level work is reported under `claude_code` instead, including work from before your organization's reports began to show `claude_meetings`. Other Claude Meetings usage, such as Claude using a member's connectors in a meeting, is reported as that member's own usage and not under `claude_meetings`.

This per-user report, which needs the `read:analytics` scope, includes only usage attributed to a user account. To view all usage by product, call `GET /v1/organizations/analytics/usage_report` with `group_by[]=product`.